# Code review: a redundant `skills/get` after listing

**Context.** This MCP host builds its skill registry against a server that declares the Skills Extension (SEP-2640, created 2026-04-23). It is written with the illustrative client-side Python wrappers from that proposal's non-normative SDK guidelines. The refunds skill is one that the server includes in its listing.

```python
skills = await client.list_skills()
# fetch the full details of a skill we just listed
entry = await client.get_skill(
    "skill://acme/billing/refunds/SKILL.md")
```

**Comment 1: remove the second call.** `list_skills()` calls `skills/list` and handles pagination. Each entry it returns is deliberately the skill's whole manifest, not a summary: the `frontmatter` verbatim, and the full `resources` set with digests. Nothing is left for `get_skill()` to fill in, and the proposal says that `skills/get` is never required to complete a listed entry.

**Comment 2: the pattern gets expensive.** One pass through the listing already supplies what the host needs to build the registry, show the skill to the user for approval, tie that approval to specific content and verify each file read later. Repeating this code for every skill adds a round-trip per skill, and the design avoids that mainly for hosts connected to many servers or to servers with large catalogs.

**Comment 3: keep `get_skill()` for two other paths.** It calls `skills/get`, which works whether or not the skill was listed. Use it to refresh one entry without enumerating the catalog again, typically after a digest mismatch, and to obtain the entry of a skill that a partial listing left out.

**Comment 4: handle an empty result.** `list_skills()` may return nothing, so the registry code should accept an empty `skills` value.